To see how much room a cleanup recovers in a long Claude Code session, measure Claude's working memory before and after. First find out what occupies the most of the context window. Then choose by what comes next: the same feature calls for a summary, which may drop details, while new work calls for a full wipe. Measure once more and compare. The measuring command is `/context`, the summary is `/compact`, and the wipe is `/clear`.

Starting something new:

```
/context
/clear
/context
```